**Single-package OpenTelemetry installs for Anthropic SDK users**

`opentelemetry-sdk` (Python and Ruby), `open-telemetry/sdk` (PHP) and `OpenTelemetry.Exporter.Console` (C#) are the one-package additions for printing Anthropic SDK spans. They apply to applications that don't use the OpenTelemetry SDK yet.

| Language | Command |
|---|---|
| Python | `pip install opentelemetry-sdk` |
| Ruby | `bundle add opentelemetry-sdk` |
| PHP | `composer require open-telemetry/sdk` |
| C# | `dotnet add package OpenTelemetry.Exporter.Console` |

Python and Ruby share a package name, while the PHP name has a hyphen in `open-telemetry`.